**Q: What does Agent Approval Check post on a PR, and what actually stops the merge?**

Agent Approval Check, from the anthropics/claude-code-action repository, posts two things on a pull request with AI-agent activity. The first is a commit status named `agent-approval-check`. It reads `success` once the number of distinct human approvals reaches the `required_approvals` input, and `pending` otherwise. The second is a sticky PR comment explaining what is still needed.

The merge block comes from GitHub. Mark `agent-approval-check` as a required status check on your protected branches, and GitHub will refuse to merge the PR until that status is green.